**`anthropic-version` on Get Federation Rule**

The `anthropic-version` header is an optional string on the Claude API's Get Federation Rule endpoint, `GET /v1/organizations/federation_rules/{federation_rule_id}`, which retrieves one workload identity federation rule. The example curl request for this endpoint includes it with the value `2026-10-21`:

```bash
-H 'anthropic-version: 2026-10-21'
```

Authentication is a separate matter and is mandatory: the request needs an OAuth access token with the `org:admin` scope, and Admin API keys are not accepted.